Owen is the one engineer at a small publisher who looks after the timers, servers and glue tooling that keep the team's Claude Code automations going. He spends more hours on that plumbing than on the automations, and he wonders whether he still has to.

Anthropic described this situation when it introduced Claude Code routines in research preview on April 14, 2026. According to Anthropic, developers already used Claude Code to automate the software development cycle, but until then they managed cron jobs, infrastructure and additional tooling like MCP servers themselves. A routine, an automation configured once with a prompt, a repo and connectors, ships with access to the user's repos and connectors. Owen can therefore package an automation as a routine and set it to run on a schedule or trigger.